**Which tool handles which job for Claude in Microsoft Foundry**

Administering Claude in Microsoft Foundry happens largely on the Azure side. The entries below start from what a person wants done and name where it gets done.

*A teammate's calls come back as `403 Forbidden`.* Look at Azure role-based access control (RBAC), the system that assigns roles to Azure accounts. Insufficient permissions are a possible cause of this status, and the fix is giving the account an appropriate role. **Foundry User** and **Cognitive Services User** are two examples.

*The application needs more throughput than its rate limit allows.* An increase is requested in the Azure portal or by contacting Azure support.

*A manager wants next month's spending estimate.* Azure's Cost Management both monitors and forecasts the costs of Claude usage. That usage is counted in Claude Consumption Units (CCUs), the billing unit on Foundry. The meter runs hourly, while the invoice arrives once a month and covers usage that has already occurred.

*An engineer wants a history to consult when something looks wrong.* Configure Azure's logging services inside the organization's own Azure subscription. Anthropic's recommendation is a rolling record of activity spanning no fewer than 30 days, which supports both studying usage patterns and investigating problems. Enabling these logs leaves Microsoft's and Anthropic's access to content limited to what billing and service operation need.